**Decision guide: Zoom REST API, Zoom MCP, or both**

This guide follows the "API vs MCP Routing Matrix (Hard Stop)" in `zoom-general`, the cross-product reference skill of the partner-built Zoom plugin for Claude (repository `anthropics/knowledge-work-plugins`). MCP stands for Model Context Protocol. Names in code type are plugin skills that a request can be routed to.

**1. Must the work run the same way every time?** Deterministic backend automation, account or user configuration, reporting and scheduled jobs go to `zoom-rest-api`. The skill's reason is that this path offers explicit request/response control and repeatable behavior. It warns against replacing deterministic backend APIs with MCP-only routing.

**2. Does an AI agent pick its tools as it goes?** Dynamic tool choice by an agent, or a need for cross-platform AI tool interoperability, goes to `zoom-mcp`, since MCP is optimized for dynamic tool discovery and agentic workflows. The matching warning is not to force raw REST-first routing onto AI-agent tool orchestration.

**3. Are both answers yes?** An enterprise AI architecture with a stable core and an adaptive AI layer takes the hybrid route, `zoom-rest-api + zoom-mcp`. The APIs run core system actions, while MCP exposes curated AI tools and context. The skill prefers this hybrid whenever a user needs stable automation as well as AI-driven interactions.

**4. Is the intent unclear?** If a prompt matches the API and MCP paths with similar confidence, the skill instructs Claude to ask one short question before execution:

> Do you want deterministic REST API automation, AI-agent MCP tooling, or a hybrid of both?

| Answer | Route |
|---|---|
| REST | `zoom-rest-api` |
| MCP | `zoom-mcp` |
| Hybrid | `zoom-rest-api + zoom-mcp` |